A legal drafting product has a growing library of agent skills, and its infrastructure engineer would like to keep them in a storage bucket. With the upgrade from 0.18.0 scheduled for the weekend, it seems efficient to make both changes together, while keeping the old images around in case Monday goes badly.

The setting for this in self-hosted Claude Managed Agents is `skills.store`, which keeps skills in a bucket. Turning it on during the upgrade would undercut the fallback, though. After servers have run with `skills.store`, releases 0.18.0 and earlier don't start on that database, so the saved images couldn't simply be started against it.

Split the work into two stages. Upgrade to 0.20.0 without the setting and run it long enough to be sure of keeping that release. Add `skills.store` afterward, under `server.config` on Kubernetes or in `compose.config.yaml` on Docker Compose.